Claude's in-line visualizations, announced by Anthropic in beta on March 12, 2026, can be changed after they first appear. Claude creates a custom chart, diagram or other visual within its response and can then tweak and modify it as the conversation develops. Once a visual exists, the user can ask Claude for adjustments or ask it to dig in deeper.